**Design note: the boundary between schema and messages in Claude strict tool use**

*Context.* With `strict: true` on a tool definition, Claude's tool inputs follow the tool's `input_schema`. For applications that handle protected health information (PHI) under HIPAA, a request has two zones, and PHI is allowed in just one of them.

*Zone one: message content.* Prompts and responses fall under HIPAA safeguards. Any PHI that the application exchanges with Claude belongs here and nowhere else.

*Zone two: tool schemas.* The Claude API stores compiled schemas in a cache that is separate from message content. Entries in that cache lack the PHI protections given to prompts and responses. They are also held after the request is over, for up to 24 hours since last use.

*Rule.* Let the schema describe the shape of the data, and let messages carry the values.

| Schema element | Acceptable content | Not acceptable |
| --- | --- | --- |
| Property names | Generic labels such as `check_in` | Names that contain PHI |
| `enum` values | Fixed options such as `[1, 2, 3, 4]` | Lists of PHI values |
| `const` values | A fixed value with no PHI | A value that is PHI |
| `pattern` | A general format | A regular expression that embeds PHI |

*Consequence for generated schemas.* Code that builds an `input_schema` at runtime from health records can copy PHI into one of these four elements without anyone typing it in. Such code should pass the record data in the prompt instead and keep the schema generic.